**We already know what permissions each local MCP server has. Why would we bother logging its activity too?**

Permissions show what a server could have done, and an incident review needs to know what it did. Where your tooling supports it, log Model Context Protocol (MCP) activity on managed machines: which server, which tool, and when. A tool here is one of the operations a server exposes to the client. If a local MCP server is later found to be compromised or overreaching, that audit trail lets reviewers reconstruct its actual behavior instead of guessing from its permissions. Whether you can capture these logs depends on your tooling, so check what yours supports before an incident happens.